**`CLAUDE_CODE_DISABLE_BACKGROUND_TASKS=1` and backgrounded commands**

`CLAUDE_CODE_DISABLE_BACKGROUND_TASKS=1` turns off all background tasks in Claude Code, which also avoids a side effect from version 2.1.352 (December 17, 2026). That release changed commands over a minute old to move to the background when a subagent has a message, on Bedrock, Vertex and Foundry or with telemetry off, though not in `claude -p` or on self-hosted runners. For a command moved that way, `PostToolUse` hooks see an empty success with no output.

```
CLAUDE_CODE_DISABLE_BACKGROUND_TASKS=1
```